No single percentage describes what cached prompt tokens cost to read across all Claude models. Claude Opus 4.5, like most models, charges 10% of its base input price. Half that share, 5%, applies to Claude Sonnet 5.5, Sonnet 5.6, Opus 5.5 and Opus 5.6. The smallest share, 2.5%, applies to Claude Mythos 5.1, Fable 5.1, Mythos 5.2 and Fable 5.2. On Claude Opus 5.6, with input at $4 per million tokens, the prompt caching read price is therefore $0.20.